# Message threads on Claude Platform: status and access

A message thread keeps a conversation on Anthropic's servers for a short time. The client sends the full conversation, system prompt, and tools once. On later turns it sends the new messages and the `id` of the previous response. Requests get smaller, and time to first token stays lower and steadier as the conversation grows, which helps most in long agent loops.

## Release status

Message threads are a beta feature. No model has them in any other state: every model that supports threads supports them in beta.

Beta status determines how a client gets access. On the Claude API, a beta header opens up experimental features and new model capabilities before they become part of the standard API. For message threads, that header is `message-threads-2026-08-12`, and a request that uses a thread must send it.

## Where the feature lives

Threads are part of the Messages API. The applicable endpoint is `/v1/messages`, called with a `thread` parameter, and the response is the usual message. A first request adds `"thread": {"type": "create"}`. Each later request adds `"thread": {"type": "continue", "previous_message_id": "<previous id>"}`.

## Platforms

Four platforms offer message threads through the Messages API, all in beta:

| Platform | Status |
| --- | --- |
| Claude API | Beta |
| Claude Platform on AWS | Beta |
| Claude Models on Google Cloud (Anthropic managed) | Beta |
| Microsoft Foundry | Beta |

Message threads are a different feature from session threads in Claude Managed Agents, despite the similar name.